**The setup component: where to run it and how to read its log**

The setup component prepares certificates for the proxy of a Claude Enterprise MCP tunnel. On Docker Compose it's the `setup` service, and you launch it from the deployment directory. Two certificate options use it, "Setup token" and "Your own CA", and in both a good run closes its log with this line:

```text
init completed successfully
```

Without that line, correct the setup error. After a failure under "Setup token", also keep the `data/` directory and repeat the command once the error is fixed.